**How does the AskUserQuestion previews demo get Claude's HTML onto the page? Does it just inject the raw string?**

It sanitizes the string first. The browser client in the Claude Agent SDK's AskUserQuestion HTML previews demo is a React 18 app. For each option of a clarifying question, it takes the `opt.preview` HTML fragment, cleans it with DOMPurify, and renders it as a card through React's `dangerouslySetInnerHTML`. The `QuestionView` component holds that rendering logic.

DOMPurify is a second cleanup step. With `previewFormat: "html"` set, the SDK has already stripped `<script>` and `<style>` tags before the server's `canUseTool` callback sees the fragment, and the client still sanitizes what it receives before displaying it.